**Given an upload event from the Compliance API Activity Feed, how do I get the file's name?**

Take the ID from the activity and send it to the matching Compliance API metadata endpoint, because the activity itself omits names and titles. Three ID forms work: `claude_file_*` for a file, `claude_proj_doc_*` for a project document, and `claude_artifact_version_*` for an artifact.

The lookup requires a Compliance Access Key with the `read:compliance_user_data` scope. That is a different scope from `read:compliance_activities`, which reads the feed.

It can't be done in two situations: after the file, document or artifact has been deleted, and when the activity contains no ID of that kind.